`kubectl port-forward` is one way to reach a self-hosted Claude Managed Agents server running on Kubernetes, and it needs attention during an upgrade. After you upgrade the server chart and then the sandbox chart with `helm upgrade`, restart the port-forward command. This is the last step of starting the new release, and it applies only to people who connect to their server that way.